**What fields are on an MCP `Task` object, and which can be missing?**

A `Task` holds operational metadata about ongoing work. SEP-2663 (created 2026-04-27), the MCP Tasks extension proposal, defines it this way:

```typescript
interface Task {
  taskId: string;
  status: "working" | "input_required" | "completed" | "cancelled" | "failed";
  statusMessage?: string;
  createdAt: string;
  lastUpdatedAt: string;
  ttlMs: number | null;
  pollIntervalMs?: number;
}
```

Only `statusMessage` and `pollIntervalMs` are optional. `taskId` is the task's stable identifier, `status` takes one of five values, and `createdAt` and `lastUpdatedAt` are ISO 8601 timestamps. `ttlMs` is required even though its value can be `null`. SEP-2663 is kept as a historical record, and the current MCP specification is authoritative.